The audit guide of the eval-audit-and-sweep skill, from Anthropic's "Picking the Right Model" workshop, separates the tone of its checks from the tone of the report. The checks that Claude runs on an evaluation suite are declarative, but the findings delivered to the human should be framed as observations and suggestions. The guide's reason is that the eval's author almost always has context that justifies choices an outsider would flag.